The Messages API, which is direct access to Claude models on Claude Platform, is best for single-turn responses and low-level control. Three things stay on the developer's side in exchange. The developer writes the tool loop, manages the conversation history, and brings a sandbox if the application uses one. Claude Managed Agents is the alternative that runs the loop, tools and sandbox instead.